**I'd like to look at a tool's output inside my loop before it goes back to Claude. What do the Python and TypeScript tool runners give me?**

In Python, the beta tool runner has `runner.generate_tool_call_response()`, which lets you inspect or compute the tool result. The TypeScript counterpart is `generateToolResponse()`.

Guard the call, because it executes the turn's tool calls. That holds even when the turn stopped with `schema_enforcement_failed`, the stop reason that models later than Claude 5.5 can report when a response doesn't match your schema. The runner would otherwise leave such calls unrun. Use the method only when the stop reason is `tool_use`:

```python
for message in runner:
    if message.stop_reason != "tool_use":
        continue
    tool_response = runner.generate_tool_call_response()
```